**I keep seeing `BetaDirectoryConnector` in the type definitions. Is it its own resource that I can query, like a Connector?**

No. In the beta Connectors API on the Claude Platform, `BetaDirectoryConnector` is not a resource of the API. The object represents a connector's listing in the connector directory, and it shows up embedded inside other things for identification. It is used in three places: to identify a Connector Request, to identify a Connector Request Block, or to identify the listing that a Connector was added from. Think of it as the directory entry, as distinct from the Connector that belongs to your organization.